**Specification: pre-flight checks for an internal Claude API gateway**

Our gateway should catch the following requests before they leave the network. Each rule reflects a platform change from July or August 2026.

**Rule 1: reject the retired model.** Claude Opus 4.1 was retired on August 5, 2026, and all Claude API calls to `claude-opus-4-1-20250805` have returned errors since. The rejection message should recommend Claude Opus 5, Anthropic's suggested upgrade, and mention that researchers can apply to the External Researcher Access Program for ongoing access.

**Rule 2: reject fast mode on Claude Opus 4.7.**

```json
{"model": "claude-opus-4-7", "speed": "fast"}
```

Fast mode was removed for this model on July 24, 2026. The request fails outright, whereas Claude Opus 4.6 falls back to standard speed. Offer two fixes: drop `speed: "fast"`, since Claude Opus 4.7 remained available at standard speed, or move to Claude Opus 5 or Claude Opus 4.8 to keep fast mode.

**Rule 3: check thinking against effort on `claude-opus-5`.** Thinking is on by default for Claude Opus 5. A request that sends `thinking: {"type": "disabled"}` passes at effort `high` or lower and receives a 400 at `xhigh` or `max`. Callers migrating from Claude Opus 4.8 should see this flagged as a breaking change.

**Rule 4: require the beta header for mid-conversation tool changes.**

```
anthropic-beta: mid-conversation-tool-changes-2026-07-01
```

This beta, opened on July 24, 2026, allowed tools to be added or removed between turns with the prompt cache preserved. It applied to Claude Fable 5, Claude Mythos 5, Claude Opus 4.8 and Claude Opus 5, so warn callers who use the feature with any other model.